`--hook-label <label>=<values>` makes the Claude Code self-hosted orchestrator pass a session's `--metadata` label to the `spawn-runner` hook as `CLAUDE_RUNNER_META_<LABEL>`. Allowed values are written like `size=small,large` or `cpus=1..64`. A spawn request with any other value blocks the session from spawning, although fixed-fleet runners ignore labels and can take the session. Repeat the flag for each label, identically on every replica. It requires `--min-idle 0` and Claude Code v2.1.328 or later. Self-hosted environments are in public beta on Team and Enterprise plans.

```bash
claude self-hosted-runner orchestrator --hooks-dir ./hooks --min-idle 0 \
  --hook-label size=small,large --hook-label cpus=1..64
```